An agent's fortieth request may still carry file contents from its second, long after they stopped being relevant. That leftover text costs tokens and counts against limits, and it also degrades the model's focus, since context is finite and each addition returns less. Deciding at runtime which content Claude should still receive is a form of curation. On the Claude API, the beta feature that provides this selective clearing of conversation history is context editing.